**Q: What's in the tests folder of the claude-quickstarts Browser Use Demo, and roughly how big is each part?**

According to its README, the `tests/` directory of Anthropic's Browser Use Demo holds one shared support file and three test files:

```
tests/
├── conftest.py
├── test_message_renderer.py
├── test_streamlit_helpers.py
└── test_integration.py
```

`conftest.py` contains the shared fixtures and mocks. The largest test file is `test_message_renderer.py`, with about 300 test cases for the MessageRenderer class. Next comes `test_streamlit_helpers.py`, with about 150 test cases for helper functions. `test_integration.py` is the smallest, with about 50 end-to-end integration test cases. All three counts are the README's approximate figures.